Whether to rebalance is marked for discussion, a partial Roth conversion as worth modeling, 529 funding as having a comparison ready, and Casey's reaching 59½ as "no action, just flag" in the fictional Miller example. Below these topics, a planning platform snapshot shows a plan last updated 2026-05-14, net worth of $3.2M, an 81% probability of success and a retirement goal of $150,000 a year starting 2030. The sample `/pre-meeting` document in Anthropic's Claude for Financial Advisors plugin puts all this under Planning Opportunities.